**A 401 or 403 in a channel where a broader credential exists**

Suppose a Slack channel has its own credential for a host and the workspace has another for that same host. Claude Tag picks the channel's. Should that request come back with a 401 or 403, the workspace credential is not tried in its place, and neither is one from the Slack page, the organization-wide root scope. The rule at work is that the narrowest scope wins, ranked channel, then workspace, then Slack page, without any fallback.